The `/runbook` skill in Anthropic's Operations plugin closes its tips with the advice to "Test the runbook". The method it recommends has two parts. Someone unfamiliar with the process follows the runbook, and the writer then fixes the places where that person gets stuck. This is the third of the skill's three tips, after being specific and including failure modes.